**How do I get a thread ID out of a Slack link?**

*New to this. I'm trying to match a thread to its Claude Tag sessions in the Compliance API, and all I have is the URL.*

The link contains both values you compare against a session's `slack` field. Take this one:

```
https://example.slack.com/archives/C0456EFGH/p1700000000000100
```

Its `channel_id` is `C0456EFGH`. For the `thread_id`, take the number following `p` and put a period ahead of its final six digits, which gives `1700000000.000100`. That rule is for a link to the start of the thread. If you copied a link to a reply, read the `thread_id` from the link's `thread_ts` parameter. Listing sessions this way requires the Enterprise plan with the Compliance API enabled.